**Which component handles native Entra sign-in on each platform**

A Windows 10 or later machine already includes a Microsoft sign-in component called Web Account Manager, abbreviated WAM. A Mac gets the equivalent from the Intune Company Portal app working with the Microsoft Enterprise SSO plug-in. When Claude Desktop on 3P signs in to Microsoft Entra ID without a browser or device code, it relies on whichever of these the platform has. The shared name for both is the OS identity broker.